**Q: When Claude for Financial Advisors searches a custodian by name, it filters out results where the owner's name doesn't match the household, correct?**

No. The plugin's rules for account-only systems (systems that record accounts and their owners but have no household object, such as custodians) tell Claude to show the advisor every account the name search returned, including one whose owner's name doesn't match. Each account on the list is to carry the owner's name, the masked account number, and the city and state that the system gives. The advisor then says which accounts belong to the household. A name mismatch doesn't rule an account out, since a joint account, a trust account or an account under a maiden name can still be the household's.